Amazon Bedrock, Claude in Microsoft Foundry, Claude Models on Google Cloud and Claude Platform on AWS share one authentication rule: code calling Claude there uses that platform's credentials. Bedrock has two variants. Claude in Amazon Bedrock (`bedrock-mantle`) serves the Messages API at `/anthropic/v1/messages`. Claude on Amazon Bedrock (`bedrock-runtime`) serves the `InvokeModel` and `Converse` APIs and SDK clients such as `AnthropicBedrock`.